**Briefing: the Affinity plugin in the Claude marketplace**

The Claude marketplace carries a listing for Affinity at claude.com/marketplace/plugins/affinity. The plugin brings a firm's Affinity data into Claude, and its tagline reads "Search, update, and prep deals without switching tabs." An "Add to Claude" link appears on the listing page.

*What users can do.* Three kinds of work are named in the listing. A user can search contacts, companies and deals. A user can prepare for meetings with their actual notes and interaction history. Records can also be updated as deals progress. These three activities match the verbs in the tagline: search, prep and update.

*What data reaches the conversation.* The listing states: "Every email captured, every meeting logged, every relationship scored by your firm is now available directly in the conversation." That claim covers three kinds of information, namely captured emails, logged meetings and the firm's relationship scores.

*How the tools divide.* Twenty-four tools are listed for the plugin, and each name begins with one of two prefixes. Three start with `create_`:

```
create_list_entry
create_note
create_reminder
```

The remaining 21 start with `get_`; examples are `get_company_info`, `get_meetings` and `get_notes`. Seven of every eight tools on the list therefore carry the `get_` prefix. The listing presents the tools by name only.